Each time a tenant reports a leak, a property-management portal's handler builds a brand-new triage assistant and then starts the conversation. The developer did it this way after learning that a conversation won't start without an assistant ID.

Half of that is right. In Claude Managed Agents the order is agent first, session second, with no exceptions, because a session (one run) requires the ID of an agent (a persisted config) that already exists. The mistake is the frequency. `agents.create()` is a one-time setup step, and calling it on every invocation piles up orphaned agents and adds create latency for nothing.

Move it into a setup script, or behind a guard such as Python's `if agent_id is None:`. Persist the returned `agent_id` in a config file, env var or secrets manager. The leak handler then only loads that ID and calls `sessions.create()`.